**An old note on our team wiki says Anthropic's TypeScript SDK pulls in qs. Is that note out of date?**

It describes the state of things before mid-July 2023. Version 0.5.7 of the Anthropic TypeScript SDK (anthropic-sdk-typescript), released on 2023-07-19, removed the `qs` dependency because it was unneeded. A dependency is a package that gets installed along with the SDK, and `qs` was dropped from that list in that release. Your note most likely dates from a version before 0.5.7, such as 0.5.5 (2023-07-13) or 0.5.4 (2023-07-11). The same 0.5.7 release also exported the `ClientOptions` interface and added a flexible enum to the model param.